**Why does Notion put the Claude name on its agents when it could have hidden the model behind its own brand?**

Trust is the benefit that Notion product manager Eric Liu pointed to. Anthropic noted in a Q&A that teams can implement Claude Managed Agents in three ways: as Claude-branded agents in the product, as an unbranded engine behind their own agent, or as internal agents. Asked why Notion went Claude-branded, Liu said: "The benefit of bringing in Claude is people trust the intelligence of the model and the experience." He also described Notion's vision of being the command center for agents, where teams use their favorite agent natively within Notion.